**Q: Which endpoint kicks off a workflow run in Claude Managed Agents? I enabled workflows and assumed there'd be a method for it, but I can't find one.**

No such call exists. With dynamic workflows in Managed Agents (beta), the agent starts runs itself. You describe the work in a `user.message`, and the agent writes the workflow and decides whether the task calls for a run, meaning an execution of that workflow across many agents.

You influence that decision in two ways. The agent's `system` prompt should say which tasks call for a run, for example reviewing more than a few contracts. A user can also ask for a run directly in a `user.message`. Both depend on the agent having `multiagent` set to the `multiagent_20261001` type with `workflows` enabled.